**Two responses, two field names for one ID**

The cost report and the name lookup call the same identifier by different names. Rows from the Usage and Cost Analytics API, grouped by claude.ai project (beta, Claude Enterprise with access to project tags), hold it as `claude_project_id`, while Get Chat Project Usage and Get Project Usage hold it as `project_id`. Pair equal values and take the label from `project_name`. Have a fallback ready, such as displaying the ID, because both Claude Enterprise Analytics API endpoints can leave a project unnamed.